A connected service that has to be ready every time calls for one of two approaches in Claude: selecting Always available under Tool access, or setting that connector's access individually. For most other tasks, letting Claude search for the connectors most relevant to the request works well. That search-first behavior is the On demand mode, which all users of Claude, Cowork, Claude Desktop, and Claude Mobile can select per conversation.